**Which setting turns on the big-output-to-file behavior in Managed Agents? I assumed it was an MCP-only option with a 100k token limit.**

There is no setting to turn on, and both assumptions need adjusting. Claude Managed Agents offloads large tool output to a sandbox file automatically, with no configuration. The 100,000 threshold counts characters, not tokens; 100,000 characters works out to roughly 25,000 tokens, so the offload starts much earlier than a 100k-token limit would. It also isn't limited to tools from MCP (Model Context Protocol) servers. Built-in agent tools, such as `bash`, `grep` and `web_fetch`, are covered by the same rule: past the threshold, the agent gets a truncated preview and a file path.